How long will conversations, projects, and files from the old web app stay with Anthropic? An administrator planning the move to Claude Desktop may need that answer, because the Claude for Government Web import depends on Anthropic still holding the data. Retention questions about an agency's data from the retired Claude for Government Web go to the agency's Anthropic representative.